`claude setup-token` generates an OAuth token that lets a Claude Code CI job receive claude.ai server-managed settings, which a Claude Console API key doesn't deliver. Authorize the token for the Team or Enterprise organization, set it as `CLAUDE_CODE_OAUTH_TOKEN` in the job's environment, and remove any credential that takes precedence, such as `ANTHROPIC_API_KEY`.

```bash
claude setup-token
# in the job's environment
unset ANTHROPIC_API_KEY
export CLAUDE_CODE_OAUTH_TOKEN="<token>"
```

Jobs run with `--bare` can't use this approach, because bare mode doesn't read `CLAUDE_CODE_OAUTH_TOKEN`. The alternative is endpoint-managed settings: deploy a managed settings file to the machine running the job.